**Reporting a bad token as a return value**

A caller checking a token in the authentication example of Anthropic's "Scaling agentic coding across your organization" reads a dictionary and doesn't have to catch the JWT library's expiry or invalid-token exceptions. A caught `jwt.ExpiredSignatureError` becomes the first result below, and a caught `jwt.InvalidTokenError` becomes the second:

```python
{'valid': False, 'error': 'Token expired'}
{'valid': False, 'error': 'Invalid token'}
```

Decoding is done with `jwt.decode(token, self.secret_key, algorithms=['HS256'])`, and a good token yields `'valid': True` with its `user_id` and `type`. The method that works this way is `verify_token` on the sample `AuthSystem` class.